**Which command starts Laravel Boost, and what does Claude get from it?**

The Laravel Boost plugin from the Claude marketplace runs as an MCP server, a process that Claude connects to, by way of this Artisan command:

```
php artisan boost:mcp
```

Running it this way gives Claude direct access to the Laravel application's structure and capabilities. The command goes through Artisan, which is the same route by which Laravel Boost integrates with a Laravel project in general. That access is what the plugin's assistance rests on: its marketplace listing describes the help it offers with Eloquent queries, routes, migrations and code generation as context-aware.